**Q: I set a connector tool to "Always allow" and my chat is in Auto, yet Claude on my work account still asks before making edits. Is something broken?**

Probably not, if your work account is on a Claude Team or Enterprise plan. On those plans, your organization's setting also counts. Claude may still ask before it uses a connector tool that can make changes, even when you've set that tool to **Always allow** or the conversation's permission mode is **Auto**, unless an admin allows it.

Normally **Always allow** makes Claude skip the question for a tool, and **Auto** lets Claude use a **Needs approval** tool without asking unless an automated check flags the action as risky. For tools that can make changes on Team and Enterprise plans, skipping the prompt can depend on an admin.